An aquarium's feeding controller occasionally dispenses food for a request that had already been answered. Its C# logic acts on each request as it appears and never checks for an earlier outcome. In a Claude Managed Agents (beta) event stream, the server's result for a custom tool call, one that the client executes, can show up ahead of the call. The remedy is to remember finished IDs in a `HashSet<string>` named `closed` and to guard the call case with it. Each result event also removes the ID from `approved`, the dictionary of allowed calls awaiting the server's echoed confirmation, so the tool doesn't run later either.

```csharp
case BetaManagedAgentsAgentCustomToolUseEvent call when !closed.Contains(call.ID):
    // decide by permission here
    break;
case BetaManagedAgentsUserCustomToolResultEvent result:
    approved.Remove(result.CustomToolUseID);
    closed.Add(result.CustomToolUseID);
    break;
```

Both cases belong in the `switch (e.Value)` that handles each stream item.